**I'm new to Managed Agents on Amazon Bedrock. I assumed Send Events was only for chat messages. Can it do anything else?**

It does more than chat. The beta Send Events endpoint (`POST /anthropic/v1/sessions/{session_id}/events`) accepts six kinds of event in its `events` array:

1. A user message (`user.message`).
2. A user interrupt (`user.interrupt`), which pauses the agent.
3. A tool confirmation, which confirms or denies a request to execute a tool.
4. A custom tool result (`user.custom_tool_result`), which supplies the output of a custom tool execution.
5. A system message, which adds privileged context to the session.
6. An MCP elicitation response (`user.mcp_elicitation_response`), which answers an `agent.mcp_elicitation` event.

Some kinds restrict what can share a request. Only one system message is allowed per request, and an elicitation response can travel only with other elicitation responses and interrupts.